**Choosing which Bedrock memory store Terraform retrieves**

A memory store on Amazon Bedrock, meaning a named container for agent memories, is identified by an ID shaped like `memstore_...`. When the Anthropic Terraform provider (public beta) looks a store up through its `anthropic_beta_bedrock_memory_store` data source, that ID must be supplied as a String, and the argument that takes it is `memory_store_id`. No other argument is required. The identical value also appears among the read-only attributes, under the name `id`.

```
memory_store_id (String)   required
id              (String)   read-only
```